Reading access logs for a pet-sitting marketplace, a developer notices that failed notifications from Claude Managed Agents come back after uneven gaps: once after seconds, once after more than a minute. One failed request, answered with a 302, never came back. Is the sender broken?

Both patterns are expected. When a Managed Agents webhook delivery fails, Anthropic retries with jittered exponential backoff, meaning growing and randomized waits, between 5 and 120 seconds. The limit is three attempts per endpoint per event, after which the event is dropped with no signal.

The exception is a response that triggers auto-disable, which is never retried. A `3xx` is such a response: redirects are not followed, and the endpoint is disabled on the first attempt. The developer should make the URL answer directly, re-enable the endpoint in the Console, and fetch the affected resources, since events emitted while it was disabled are not replayed.